# Change request review: the order of EFS workspace changes

**Proposal under review.** A platform team that offers Enterprise Frontier Safeguards (EFS) to its customers on Claude Platform submitted this plan for a workspace other than the Default Workspace:

1. Attach the customer's bucket.
2. Turn off Anthropic Human Review in a second request.
3. Turn on EFS.
4. Turn on the Compliance API at the end.

**Finding 1: the last step belongs first.** While the Compliance API is off, Anthropic refuses to turn off Human Review and refuses to turn on EFS. Steps 2 and 3 would both fail as ordered.

**Finding 2: steps 1 and 2 should be one request.** A bucket or key can't be attached while Human Review is still on, so step 1 would be refused on its own. The Admin API handles this with a single request that sets both storage fields, attaching the bucket and switching off Human Review at once.

**Finding 3: the workspace choice is correct.** The Default Workspace would reject both the EFS change and the Human Review change, so the plan should state that it must never be the target.

**Finding 4: name the operator's role.** If any part of the work needs **Encryption keys** in the Claude Console, the operator must have the Organization Admin role and must have **Organization** selected on the **Data retention** page. A control that is still missing a day after access to EFS goes to the account team or support.

**Decision.** Returned for revision: move the Compliance API to the start, and merge the bucket and Human Review changes into one Admin API request.